**Counting people without double counting**

Summing user numbers across products overstates headcount in a Claude Team organization whenever the same member is active in several of them. This applies to the Chat, Cowork, and Chat and Cowork unified lines, the last of which reports members who have the new unified Claude experience. Spend, tokens, and messages should be added across those three lines, but people should not. For how many people use Claude, read the overall active users count instead.